A member who wants their own skill or plugin published into the organization library makes a submission, which the Compliance API feed at `GET /v1/compliance/activities` logs as `org_library_submission_created`. If the submission is pulled back while still pending, with no reviewer decision yet, the feed shows `org_library_submission_withdrawn`. Acceptance, denial and the completed publishing of an accepted submission all share one type, `org_library_submission_resolved`.